A leftover interleaving beta is accepted and ignored when a request moves to a model where it does nothing, such as Claude Opus 4.6. That holds on the Claude API, Claude Platform on AWS, Amazon Bedrock (`bedrock-mantle`), and Claude Models on Google Cloud in both its Anthropic managed and Google managed forms. For Amazon Bedrock (`bedrock-runtime`), the instruction concerns placement: the value belongs in the request body, inside the `anthropic_beta` array. The beta, which lets extended thinking (deprecated) occur between tool calls, is `interleaved-thinking-2025-05-14`.